Using a Claude API beta feature from Rust takes two steps on the request params: setting the feature's field and naming the beta in a header. The `anthropic` crate (Rust SDK, beta) does not infer the header from the field, so a request with only the field set goes out without it. The method that adds the header is `add_beta()`, called with the beta name, as in this server-side refusal fallback request on the beta `MessageCreateParams`.

```rust
let params = params
    .add_beta("server-side-fallback-2026-07-01") // header
    .fallbacks(BetaFallbacksParam::Default); // field
let message = client.beta().messages().create(params).await?;
```